**Q: I'm a postdoc paying for my own Max plan. I opened Claude and I don't see any of the science tools people talk about. How do I get them?**

Claude Science, the beta set of scientific research tools for Claude, has to be turned on first. On a Pro, Max or Ultra plan you do that yourself:

1. Go to claude.ai/science.
2. Select **Turn on Claude Science**.
3. Follow the steps to set it up.

From then on, Claude Science is usable in chat on the web, desktop and mobile. Team and Enterprise plans work differently, because an Owner has to set it up for the organization first.